The lead-finder skill's output template, in Anthropic's Small Business plugin, warns about inferred email addresses, which are ones constructed from a pattern such as a standard email format. It says that sending to them at volume "is how a domain gets flagged as spam", that the damage lasts months, and that it also hits the owner's real customer email. Such contacts are marked as inferred so the outreach step can treat them differently.